Should a concert ticketing assistant piece together Claude's streamed seat-hold arguments itself? A new hire has started drafting buffer logic and asks whether the effort is needed.

On the Claude API, a streamed tool call delivers its input as `partial_json` string fragments inside `input_json_delta` events. Where the SDK supplies an accumulator helper, the helper does the joining, and the draft can be dropped. In the Anthropic Python SDK, `stream.get_final_message()` returns a message whose `tool_use` blocks carry the complete `input`.

Hand-written assembly fits two situations: the SDK lacks a helper, or the team wants full control over how the input is put together. In those cases the code starts an empty string at `content_block_start`, appends each fragment, and parses at `content_block_stop` with a guard, since fine-grained tool streaming (`eager_input_streaming`) can yield invalid JSON.